**Q: I was told `BetaCacheMissReason` in Claude's beta Messages API is just three cases: model, system and tools. Is that the complete set?**

Those three are real members, but they make up only half of the set. `BetaCacheMissReason` is a union of six types, meaning that a value takes the form of one of six object types. The three you were told about are `BetaCacheMissModelChanged`, `BetaCacheMissSystemChanged` and `BetaCacheMissToolsChanged`, and the union contains three more beyond them. Code that handles only the model, system and tools cases therefore leaves three possible variants unhandled, so it needs either branches for the remaining members or a fallback branch.